**Only Claude will ever call my tool function, so can I skip input checks and use short argument names?**

Keep both the checks and the clear names. The Claude with Amazon Bedrock course recommends that a tool function, meaning a plain Python function run when Claude needs more information, use well-named, descriptive arguments. It should also validate its inputs and raise an error if they fail validation.

The course's weather example follows this pattern. A function named `get_weather` takes an argument named `location`. If `location` is empty, it raises a `ValueError`. Otherwise it returns a weather API response as JSON.

Make the error meaningful as well, since Claude will try to call your function a second time if it gets an error.